A custom artifact in Claude is an interactive page that Claude builds from scratch for a request, and on paid plans it can save what people enter. Once it holds saved entries, you can ask Claude about them in the conversation or have Claude change them. Before a meeting, a request like "Summarize what the team added this week" gets you an overview of recent entries. When a new month begins, "Clear last month's entries" has Claude remove the old ones.